Under three weeks was the time needed to finish penetration testing effort equivalent to a full year's worth, according to one of the early results Anthropic published on May 21, 2026 about partners building on Claude Opus. The figure was reported from internal testing, not from customer environments. The company that reported it was Palo Alto Networks, working with Claude Opus.